A houseplant-swap app keeps one "try again" queue for every listing that Claude did not finish in the nightly bulk job. A few listings have cycled through it for a week, while others went through on the second attempt.

Unsuccessful requests in Claude Platform's Message Batches API fall into groups that need different treatment. In TypeScript, the outcome is `result.result.type`, and for errors the detail is `result.result.error.error.type`.

- An `"errored"` result with `invalid_request_error` is a validation error. The request has to be fixed before it is retried.
- An `"errored"` result with any other error type is handled as a server error and is safe to retry.
- An `"expired"` result is resubmitted.

The app needs two queues. Validation errors go to the developer for correction, identified by `result.custom_id`. Server errors and expired requests go into the next `client.messages.batches.create({ requests })` call.